A systems administrator at a design agency posts that Claude can now work with one of the team's apps. Within an hour, account managers reply that it does nothing for them, although approval went through without errors.

In Claude Cowork, where users delegate multi-step tasks to Claude, connectors link apps and services so that Claude can retrieve data and take actions within them. Approval by an administrator is often not the last step: many connectors are not usable until each user links their own account.

The administrator should check whether this connector requires individual OAuth setup, meaning that each person authenticates with their own account. If it does, she should send directions for authenticating. From now on, whenever she announces that a new connector is approved and live, those directions go in the same message for any connector that needs them.